A market analyst at an engineering consultancy spends his Fridays skimming local government meeting records and budget files for hints of upcoming projects. He covers perhaps forty towns and knows there are far more he never reaches.

The Pursuit plugin in the Claude marketplace describes doing this kind of watching at scale. Pursuit says it monitors 170,000+ public sector entities, and it names four kinds of material: council meetings, budget documents, strategic plans and FOIA (Freedom of Information Act) procurement data. The stated purpose is to surface buying signals, indications that an entity intends to purchase something, to go-to-market (GTM) teams.

Two of those four categories overlap with what the analyst already reads by hand. The plugin's listing is at claude.com/marketplace/plugins/pursuit and has an "Add to Claude" link.